What should turn a row red? A developer at a wedding venue group has collected Claude's settings for all Slack channels and needs rules that surface the ones breaking company policy.

The last step of a Claude Tag audit is to flag the settings and access that the organization's policy forbids. Two examples make good first rules: Claude is on in a channel that hasn't been approved, and the guest policy is `allow`.

With the Claude Tag API, a beta for Claude Enterprise organizations only, read channels with `include_inherited` set to `true` so the rules test the values that apply. Flag a channel when `settings.enabled` is `true` and it is missing from the group's approved list, or when `settings.guest_policy` is `allow` (a `restrict` policy appears as `{ "type": "restrict" }`). The matching `sources` entry names the level that set the value. Check claude.ai for channels that the lists leave out.